**Why a local Cowork session can be refused on a managed machine**

A Cowork session that runs directly on the user's machine, with Desktop signed in to claude.ai, is refused if the MDM policy or managed settings file lists API providers like this:

```json
{
  "allowedProviders": ["bedrock"]
}
```

Admitting the session has a side effect, since the same entry also allows sessions sent to Anthropic directly. In `allowedProviders` (Claude Code v2.1.285 or later), the provider that such a Cowork session counts as is `"anthropic"`.